**Q: A teammate told me that once a chat file upload starts in the Zoom Video SDK for Web, there's no way to stop it. True?**

No. `await chatClient.sendFile(file, userId)` sends a file to a specific user and returns a function, and calling that function cancels the upload. To follow the transfer, listen on the main client for `chat-file-upload-progress`. Its payload has `fileName`, `progress` as a percentage, `status` (such as `'success'` or `'fail'`) and `fileSize`. This code follows the chat guide in the Zoom plugin for Claude:

```javascript
const cancelFn = await chatClient.sendFile(file, userId);
// To cancel upload
// cancelFn();

client.on('chat-file-upload-progress', (payload) => {
  const { fileName, progress, status, fileSize } = payload;
  console.log(`Upload ${fileName}: ${progress}%`);
});
```